A legal software team has switched on the setting that lets its contract agent spread big batches across many agents. The system prompt still says only "You review contracts," and a developer wonders whether the setting alone is enough.

It isn't enough. In Claude Managed Agents (beta), enabling dynamic workflows gives the agent the ability to start runs, which are jobs where many agents follow a workflow that the agent writes. The system prompt should always add a line saying when to start one. This Python agent has both parts:

```python
agent = client.beta.agents.create(
    name="Contract Reviewer",
    model="claude-opus-5-6",
    system="You review contracts. When you're asked to review more than a few contracts, start a workflow run that reads them in parallel and combines the findings. Review one or two contracts yourself, without a run.",
    multiagent={"type": "multiagent_20261001", "workflows": {"type": "enabled"}},
)
```

The prompt sends larger batches to a run and keeps one or two contracts with the agent itself.